A language-school network deploys with Argo CD and named its Claude connector `tunnel-west`. An engineer wants to read its server certificate date, but the steps she has are written for Helm and use a different name.

Two conventions for MCP tunnel maintenance in Claude Enterprise resolve this. Argo CD and `kubectl apply` installs, Kustomize included, follow the Helm instructions wherever their tool has none of its own. Helm commands assume `values.yaml` and the install name `mcp-tunnel`, and an install with another name uses that name throughout its steps and commands. Both rules hold unless a step says otherwise.

Her install uses a setup token, so she adapts the Helm shell command:

```bash
kubectl -n tunnel-west get secret tunnel-west -o jsonpath='{.data.tls\.crt}' | base64 -d |
  openssl x509 -noout -enddate
```